**Incident review: the rename that paused every invoice session**

This illustrative review concerns Claude Managed Agents (beta, header `managed-agents-2026-04-01`) with a self-hosted sandbox and a Python SDK worker, `EnvironmentWorker`.

*What changed.* A billing team renamed a custom tool, meaning a tool that its own code runs. The agent's `tools` list received this entry:

```json
{
  "type": "custom",
  "name": "get_invoice_status",
  "description": "Look up an invoice by invoice ID.",
  "input_schema": {
    "type": "object",
    "properties": {
      "invoice_id": { "type": "string", "description": "The invoice ID" }
    },
    "required": ["invoice_id"]
  }
}
```

The worker still passed the old function through its `tools` factory:

```python
tools=lambda env: [*beta_agent_toolset_20260401(env), lookup_invoice]
```

*What happened.* Whenever the agent called the tool, it emitted an `agent.custom_tool_use` event and waited for the matching `user.custom_tool_result`. None arrived. Those sessions paused with a `requires_action` stop reason.

*Cause.* The declaration was well formed: it had `"type": "custom"`, a `name`, a `description` and an object `input_schema`. Its `name`, however, has to match the tool that the worker registers. A worker responds to nothing but the tools registered with it, and neither this worker nor any client served `get_invoice_status`. A session in that state remains paused until something posts the result.

*Fix.* The team renamed the implementation and returned it from the factory next to the built-in toolset, which is imported from `anthropic.lib.tools.agent_toolset`:

```python
tools=lambda env: [*beta_agent_toolset_20260401(env), get_invoice_status]
```

*Follow-up.* Renames now touch the agent's declaration and the worker's factory in the same change. The team's Go worker follows the same rule through `ToolsFunc`, the Go name for that factory.